Reviewing a pull request for a sales-call note taker, a team lead sees that the endpoint Zoom calls finishes all of its slow work and only then answers. He asks whether the order matters.

It does for Zoom RTMS. The troubleshooting guide in the partner-built Zoom Plugin for Claude (repository anthropics/knowledge-work-plugins) says a webhook handler should respond 200 immediately, before any processing. Awaiting heavy work first is wrong, because Zoom retries while it waits.

```javascript
// CORRECT
app.post('/webhook', (req, res) => {
  res.status(200).send();  // FIRST!

  // Then process asynchronously
  setImmediate(() => {
    handleRTMSEvent(req.body);
  });
});

// WRONG
app.post('/webhook', async (req, res) => {
  await heavyProcessing(req.body);  // Zoom retries while waiting!
  res.status(200).send();
});
```

In the correct version, `res.status(200).send()` runs first and `setImmediate` defers `handleRTMSEvent(req.body)` so that it runs asynchronously.